Every Monday, a script at a moving-company marketplace looks for stray pods on the machines meant for agents and evicts them. It also reports agent pods that drifted onto the web servers. The team wants to prevent both problems rather than clean up afterward.

A `runc` setup of self-hosted Claude Managed Agents, used when nodes can run neither gVisor nor Kata, covers the two directions separately. The taint `cma.anthropic.com/sandbox-node=true:NoSchedule`, placed on each sandbox node, keeps other pods off it. The `scheduling` block of the RuntimeClass, the Kubernetes object that selects the runtime and nodes for sandbox pods, must be kept, since without it sandboxes can run beside your other workloads:

```yaml
scheduling:
  nodeSelector:
    cma.anthropic.com/sandbox-node: "true"
  tolerations:
    - key: cma.anthropic.com/sandbox-node
      operator: Equal
      value: "true"
      effect: NoSchedule
```

Both matter because agents' commands under `runc` share the node's kernel.